Conflicts checking stays with the practitioner or firm when they use Anthropic's corporate-legal plugin (claude-for-legal repository); opening a matter records the user's own declarations and runs no check on conflicts. Retention is left alone as well, since a closed matter is moved to an archive instead of being deleted and no retention policy is applied. Both are listed under "What this skill does not do" for the plugin's matter-workspace skill, invoked as `/corporate-legal:matter-workspace`.